**Keeping on-call context attached across rotations**

On-call handoffs repeat with every rotation, and each brief depends on the same material: the handoff template, the list of channels and the team's severity definitions. Claude Cowork can keep those three things attached each time the rotation comes around. The way to do it is to create a Cowork project from the on-call folder where the handoff files live.